**External sharing is on, so why can't my client open the link?**

*Our owner enabled External sharing for our Claude Enterprise org. I sent a client a "Share & copy link" URL for an artifact from one of my chats, and she can't open it. Doesn't that setting let outsiders in?*

Not for this kind of link. External sharing is the organization setting that makes "Anyone with the link" available on Team and Enterprise plans, but your artifact is a legacy artifact (one made in a chat), and those use "Share & copy link" instead. People outside your organization can't open a link created that way, even while External sharing is turned on. It works only for members of your organization signed in with their Team or Enterprise account.